A regional operations lead at a pharmacy chain has agreed on success measures for her AI trial, but she is unsure how often to look at the numbers.

Anthropic's Enterprise AI Transformation Guide for Retail sets two rhythms for pilot metrics. It recommends tracking them weekly to catch issues early and reviewing them monthly to identify trends. It then advises adjusting the approach based on data rather than assumptions.

In practice she might check an adoption metric such as daily active users every week to spot a problem quickly, then use the monthly review to see the direction over a longer period. A change to the pilot would follow from those figures and not from a hunch. The guide says this practice creates accountability while building confidence in the retailer's AI initiatives.